You deploy the MCP tunnel stack for Claude Enterprise on a new cluster, and setup stops with a 403, or the tunnel client later writes `HTTP 403 Forbidden` to its log. One possible cause is that the cluster's egress address was never added to your organization's Claude IP allowlist. Ask an Owner or Primary Owner to add it. Every cluster, every host, and every forward proxy involved needs its egress address listed when the organization has an allowlist.